`s3_mount` is the type of the single entry in the `resources` array of the example response from the Claude API's beta Get Session (Amazon Bedrock) endpoint, which retrieves a Managed Agents session. The entry carries `id` (prefixed `sesrsc_` in the example), `s3_uri`, `region`, `mount_path`, `mount_as`, `is_output`, `description`, `instructions`, `created_at` and `updated_at`.

```json
{
  "id": "sesrsc_011CZkZB2nPq8yVxKdE4wQ1b",
  "created_at": "2026-03-15T10:00:00Z",
  "description": "The finished claim report",
  "instructions": null,
  "is_output": true,
  "mount_as": "read_write",
  "mount_path": "/mnt/outputs",
  "region": "us-east-1",
  "s3_uri": "s3://acme-agents/outputs/sesn_011CZkZAtmR3yMPDzynEDxu7/",
  "type": "s3_mount",
  "updated_at": "2026-03-15T10:00:00Z"
}
```